Details of an automatic raise appear in a spend-limit row only when the limit comes from the member's own per-user limit, meaning `source` has type `user`, and that limit was automatically raised. In any other case the field is `null`. The field is `auto_raise`, read from each `items` entry of the Anthropic Terraform provider's `anthropic_effective_spend_limits` data source, and it belongs to the limit that `spend_limit_id` points to.

```hcl
data "anthropic_effective_spend_limits" "report" {}

output "raised_rows" {
  value = [for r in data.anthropic_effective_spend_limits.report.items : r if r.auto_raise != null]
}
```